**Get Bundle Repositories: order, paging, and names**

Get Bundle Repositories, part of the beta Claude Tag API for Claude Enterprise organizations, returns a Bundle's write access list (`repositories`) and read-only list (`read_only_repositories`) in one unpaginated response. Each list is sorted by Unicode code point with case ignored, so `acme/api` comes before `acme/Web`. The entries carry the names that GitHub has when the request is made, which means a renamed repository or GitHub organization appears under its new name.